When a workload runs at high frequency and both latency and cost matter, Anthropic has a Claude model class designed for that situation. No other class in the family costs less or runs faster, according to the company's model selection article dated July 24, 2026. Anthropic calls this class Haiku, and it sits in the lineup alongside Fable, Opus and Sonnet.